**Briefing: the SingleStore plugin for Claude Code**

The Claude plugin marketplace lists a plugin called Singlestore, made by SingleStore. Its listing describes it as the official SingleStore plugin for Claude Code and names four things it provides: a hosted MCP (Model Context Protocol) connection, schema exploration, read-only Starter queries, and local Docker helpers.

*Developer tier.* The marketplace shows the plugin's developer tier as Verified. According to the marketplace, Verified plugins come from developers whose identity Anthropic has verified. In this case that developer is SingleStore.

*Connector.* One connector ships with the plugin. It is named Singlestore, and it connects to `mcp.singlestore.com`.

*Skills and commands.* Besides the connector, the package holds seven other pieces, three skills and four slash commands.

The skills are:

- `singlestore-cloud-deploy`
- `singlestore-integrations`
- `singlestore-knowledge`

The slash commands are:

- `/singlestore-explore`
- `/singlestore-local`
- `/singlestore-query`
- `/singlestore-setup`

The names show which group an item belongs to. All seven contain `singlestore-` followed by a word or phrase for the job, but only the four commands begin with a slash. Counting the connector, the marketplace page lists eight included items in total, and it offers the plugin through an "Add to Claude" link.